**Q: I remember Anthropic's Boris Cherny saying engineering productivity comes from infrastructure and not from longer hours. Is that right?**

That's right. Boris Cherny, who created Claude Code at Anthropic, made the point in his Office Hours conversation with Niklas Gustavsson, Spotify's Chief Architect and VP of Engineering. Cherny said that in engineering, "productivity is always about investing in infrastructure." He added: "It's not about working more hours, it's about just making the infrastructure better and better." The remark came while he was discussing automated quality practices, such as those written into a skill or a CLAUDE.md file for Claude to carry out. He offered that kind of automation as one more example of the general rule.